Dev, a contractor in a hurry, already has an API token for his client's error tracker and pastes it into the credential vault to skip a browser sign-in. The hosted Sentry MCP server rejects it.

The header scheme is the reason. The hosted Sentry MCP server accepts user tokens only as `Authorization: Sentry-Bearer`, while a Managed Agents `static_bearer` vault credential sends `Bearer`. The Sentry autofix quickstart in anthropics/claude-quickstarts therefore signs in with OAuth and says not to switch the credential type:

```bash
npm run sentry-login
```

The same command answers a related failure. If the server exits with "no Sentry credential", `npm run sentry-login` either never ran or ran against a different vault. Running it again replaces the old credential.